Anthropic's recommended streaming helper for Python, `client.messages.stream()`, accumulates state while a Claude API response arrives. That accumulation is why it is preferred over the low-level `messages.create(stream=True)` form, which yields raw events and builds no final message. The helper is opened in a `with` block and is the default choice unless a program needs only raw events and wants lower memory use.

```python
with client.messages.stream(
    model="claude-opus-5-6",
    max_tokens=64000,
    messages=[{"role": "user", "content": "Explain how tides work"}]
) as stream:
    for text in stream.text_stream:
        print(text, end="", flush=True)
```